"AI Fluency for small businesses" on Claude Academy has five parts:

- Introduction and AI Fluency framework (2 lessons)
- How AI works (1 lesson)
- The Description-Discernment loop (1 lesson)
- The Delegation-Diligence loop (1 lesson)
- Putting it all together (2 lessons)

In the introductory part, learners articulate their values, goals, and constraints so that every future AI interaction starts from the right context.